**Does a `cache_control` breakpoint search the whole conversation for something to reuse?**

*I assumed Claude API prompt caching scans all the way back to the first message for a match.*

It doesn't. From each breakpoint, the lookup walks backward through at most 20 positions in search of an earlier cache entry. If one turn adds more than 20 positions of content, such as a long sequential tool loop or many text or image blocks, the previous request's entry is out of reach. The next request's breakpoint finds nothing and misses, and the miss is silent. One counting rule helps: on the Claude API, a run of consecutive `tool_use` blocks takes a single position, and so does a run of consecutive `tool_result` blocks.